A programmer writing a Windows app for a book club's video meetings already shows the host's own camera once the session starts. Now he is writing the handler for camera changes and wants to go through the affected people without treating the host like a remote guest.

The Zoom plugin's Windows Canvas API example, in Anthropic's knowledge-work-plugins repository, shows how. The Zoom Video SDK passes `onUserVideoStatusChanged` an `IVideoSDKVector<IZoomVideoSDKUser*>` list, which the handler walks with `GetCount()` and `GetItem(i)`. Before the loop, it gets the local user with `g_sdk->getSessionInfo()->getMyself()` and then skips that user, because self video is handled separately, with a subscription made in `onSessionJoin`.

```cpp
IZoomVideoSDKUser* myself = g_sdk->getSessionInfo()->getMyself();

for (int i = 0; i < userList->GetCount(); i++) {
    IZoomVideoSDKUser* user = userList->GetItem(i);

    // Skip self (handled separately)
    if (user == myself) continue;
}
```

The rest of the loop body checks whether each remaining user's video is on.